A public library's reading-recommendation project has two worries about its GitHub Actions deploy. The job commits a file back to `main`, which could set the job off again. And a run that waited in line might start from an outdated copy of that file.

The file is `claude-lock.json`, where `ant apply` (CLI 1.30.0 or later) stores the IDs of the Claude API resources it manages. One setting handles each worry:

```yaml
on:
  push:
    branches: [main]
    paths-ignore: [claude-lock.json]
```

```yaml
steps:
  - uses: actions/checkout@v5
    with:
      ref: main
```

`paths-ignore` means the lockfile commit doesn't trigger another run. `ref: main` checks out the current tip of the branch, so a queued run includes the lockfile that the run before it committed.